Permissions in Claude's "Install as app" feature, which installs artifacts as Mac and Windows apps, cover only the current version of an app. Claude asks for permission again after every update, even when the update is the user's own edit. There is an exception to note: if part of an app comes from another website, that part can change without Claude asking again.